**Is `TUNNEL_ID` also the key in Helm values? I know the Docker Compose side of Claude Enterprise MCP tunnels, but the install with the bad values runs on Helm.**

No, the names change with the install type. Helm values call them `tunnel.domain` and `tunnel.id`. `TUNNEL_DOMAIN` and `TUNNEL_ID` belong to Docker Compose, where you edit them in the first host's `.env` file.

Either way, have an Owner (Owner or Primary Owner) read the values from the correct tunnel's page in claude.ai, replace each value that is wrong, and hold the edit back from deployment for now, since deploying is a later step. If Argo CD manages the Helm install, turn off automated sync, record `setup.skip`, and set it to `false` before you edit.